**Q: I exported Rollup Breakdown from TRES Finance and it came out blank. Does that mean the export is broken?**

Not if your organization has no rollups configured, because the report is empty in that case. According to the TRES Finance report catalog, Rollup Breakdown (API type `ROLLUP_BREAKDOWN`) is only relevant for organizations using rollup/aggregation rules, and it expands aggregated transactions. It has one raw_data tab of 46 columns with the Transaction Ledger's structure, plus Rollup Parent TX Hash. Its uses are rollup verification (comparing the sum of individual transactions against the rollup entry), granular staking analysis of individual reward events, and audit detail in the form of individual transaction hashes.